Traffic between an application and a Claude Managed Agents (beta) session flows both inward and outward as events, and a single URL handles the two directions. To hand the session a user message or a tool result, the application issues `POST` on `/v1/sessions/{session_id}/events`; this is SendEvents. To read events back, it issues `GET` on that same URL and walks through the pages of the response; this is ListEvents. Each request carries the `anthropic-beta: managed-agents-2026-04-01` header alongside the API key and `anthropic-version`.